**Ketryx MCP only covers Jira and GitHub, correct?**

No, the coverage described is wider than those two. The Ketryx listing in the Claude marketplace says that Ketryx MCP answers compliance questions across a user's entire toolchain, and it names six systems: Jira, JAMA, GitHub, TestRail, Polarion and Azure DevOps. Jira and GitHub are both included, but JAMA, TestRail, Polarion and Azure DevOps appear alongside them. According to the same listing, Ketryx MCP works by giving AI tools direct access to the user's unified compliance data, and the answers to compliance questions are described as instant and auditable.